**When is paying for Claude's 1-hour prompt cache just wasted money?**

In two traffic patterns. The first is a loop that never pauses. The 5-minute default already survives between turns, so the 2x write price (versus 1.25x) buys nothing. In Anthropic's no-pause tests the default cost about 19% less than the 1-hour setting on Claude Sonnet 5.5 and about 15% to 18% less on Claude Opus 5.5.

The second is a gap longer than an hour. On any model, such a gap outlasts both durations, so the next request must write the prefix again, and the 1-hour setting does so at its higher rate. If long absences dominate your pauses, stay on the default.